The `async-retry` options object in the Zoom plugin's Recording Download Pipeline example controls how a failed Zoom cloud recording download is repeated. It sets `retries` to 3, `factor` to 2, `minTimeout` to 1000 and `maxTimeout` to 10000. Its `onRetry` callback writes the attempt number and the error message to the console.

```javascript
{
  retries: 3,
  factor: 2,
  minTimeout: 1000,
  maxTimeout: 10000,
  onRetry: (error, attempt) => {
    console.log(`Retry attempt ${attempt}: ${error.message}`);
  }
}
```